Lin, a student building her first web project on Windows, wanted Claude Code to test her signup form in Chrome. Each attempt failed, and the error showed that the native messaging host was crashing as soon as it started. She considered hunting for the settings and editing them by hand.

A simpler step comes first. Claude Code's Chrome integration relies on a native messaging host configuration, which Claude Code installs the first time the integration is enabled and which Chrome reads on startup. On Windows, if the native messaging host crashes on startup, the suggested fix is to try reinstalling Claude Code, because reinstalling regenerates the host configuration.

Since Chrome picks up that configuration when it starts, Lin may also need to restart Chrome if the Claude in Chrome extension isn't detected afterward.